Can Claude carry knowledge from one conversation into the next through a HIPAA eligible feature? It can, by recording what it learns in files under `/memories` and reading them back on demand while the application handles the actual storage. Claude Platform marks the feature responsible, the memory tool, as eligible for HIPAA. The eligibility is stated for Messages API requests sent to `/v1/messages` with the `memory` tool.